Claude Mythos 5.2 bills five kinds of tokens, each per million tokens (MTok):

- Input: $8
- Output: $40
- 5-minute cache write: $10
- 1-hour cache write: $16
- Cache read: $0.20

The three cache rates apply to prompt caching. Requests sent through the Batch API receive a 50% discount on input and on output. The model is available only to organizations verified through Anthropic's verification programs.